**Four chores, one mechanism**

Marcus leads a small mobile team and keeps a list of annoyances from their Claude Code sessions. Edited files need tidying by hand, some commands should never be run, people stare at terminals waiting for a question, and the same background gets pasted in each morning.

Each item maps to a typical use of Claude Code hooks, which are user-defined shell commands that Claude Code runs at set points in its lifecycle. A hook can format a file after an edit. It can validate a command, or block it before it executes. It can send a notification when Claude needs input, and it can inject context when a session starts. More broadly, hooks serve three purposes: enforcing project rules, automating repetitive tasks, and connecting Claude Code to tools a team already uses. Marcus adds the hooks to a settings file.